**A one-line status label for long reasoning**

*I don't want paragraphs of summarized thinking in my UI. I'd like a short "working on X" line that updates. Is there something built in, and is it exclusive to the newest Opus?*

The feature is called thinking titles, and the setting is `display: "titles"`. With it, Claude Opus 5.6 can stream short titles that say what it's working on, which suits a progress label in an interface. Titles take the place of the thinking summary, so choosing them means giving up the summary that `display: "summarized"` provides. They aren't exclusive to Claude Opus 5.6: thinking titles are in beta on Claude 4 and later models.